**Summarizing only the opening of a document**

A first-pass ranking of documents needs little detail, so a summary made for that purpose does not have to cover the full text. The Claude Cookbook guide "Summarization with Claude" applies this in its Summary Indexed Documents example, where summaries act as the index that queries are scored against. Each sublease agreement is summarized from its beginning alone. In the Python method `_generate_legal_summary`, the truncation appears inside the prompt string:

```python
{content[:2000]}...
```